Developers building an application that searches biomedical research through Claude do not have to work in the Claude apps, because the Messages API can connect to the literature directly. The mechanism is the MCP connector, a beta feature enabled by sending the header `anthropic-beta: mcp-client-2025-11-20`, and an Anthropic API key is needed as well. The server to point it at is the PubMed MCP server, whose URL is `https://pubmed.mcp.claude.com/mcp`.